**Structured outputs for an eval judge**

Structured outputs, requested on the Claude API through `output_config.format` with a JSON schema, are the preferred way to get a verdict from an eval's Claude judge call. The alternative, a prompt saying "respond with only JSON", yields free-text JSON that fails on unescaped quotes in the explanation often enough to matter. With a schema, parsing the judge's response is deterministic, on the condition that `stop_reason` is `end_turn`.